**Clearing proposed text out of the input box**

Olu teaches programming and projects his terminal in class. Each time Claude Code finishes a reply, a proposed next request can appear in the input box and give away the step he wants students to work out. He has been typing a character to dismiss it.

That text is a prompt suggestion, and Claude Code offers three ways to disable prompt suggestions entirely. Any one is enough:

* Turn off **Prompt suggestions** in `/config`.
* Set `promptSuggestionEnabled` to `false` in the settings file.
* Set an environment variable to `false`:

```bash
export CLAUDE_CODE_ENABLE_PROMPT_SUGGESTION=false
```

The environment variable takes precedence over the setting. If Olu exports it in the terminal he uses for lectures, suggestions stay off there even when `promptSuggestionEnabled` allows them.